An office furniture dealer's leads all scored about the same, yet he still has to pick someone to phone on Monday morning.

When top and bottom composite scores differ by less than 10 points, the lead-triage skill in Anthropic's Small Business plugin orders HubSpot leads by a six-step ladder instead of the composite:

1. `hs_lead_status`: `NEW` before `IN_PROGRESS` before empty.
2. `hs_is_unworked` = `true`, meaning nobody has touched the lead yet.
3. `hs_buying_role`: contains `DECISION_MAKER`, then `CHAMPION`, then the rest.
4. `jobtitle`: seniority words (VP, Director, Head, Chief, Owner, Manager).
5. `num_associated_deals` ≥ 1, meaning pipeline is already attached.
6. `createdate`: newest first.

Status is the first rung, so the dealer's `NEW` leads come ahead of those marked `IN_PROGRESS`.